**Create Federation Issuer and List Federation Issuers (Claude API)**

Create Federation Issuer and List Federation Issuers are two Claude API Organization operations that share one path and differ by HTTP method. Create uses `POST` and List uses `GET`:

```
POST /v1/organizations/federation_issuers
GET  /v1/organizations/federation_issuers
```

Both operations require an OAuth access token with the `org:admin` scope, available from `ant auth login --scope org:admin` or a workload identity federation rule. Admin API keys are not accepted for either call.